**Q: Which method aborts an in-flight request in the Anthropic Rust SDK?**

I've been hunting for some abort call or cancellation handle and can't work out what to use. Sometimes I've read enough of a streamed reply and want to quit early.

**A:** Cancellation in this SDK works by dropping. When you drop a stream that `create_stream()` returned, it's cancelled, and the same rule covers any other request that hasn't finished yet. For example, this reads one event and then abandons the rest:

```rust
let mut stream = client.messages().create_stream(params).accumulate().await?;
if let Some(event) = stream.try_next().await? {
    if let Some(text) = event.text_delta() {
        print!("{text}");
    }
}
drop(stream);
```

Letting the value go out of scope drops it as well. Keep in mind that the Rust SDK is still in beta, and minor releases before 1.0 can include breaking changes.